To be safe, the author of a beekeeping hive-notes app clears environment variables at startup before creating a Claude API client. The worry is that a stray key on the host might be picked up alongside the token that the code supplies.

That cleanup is unnecessary with the Python `anthropic` SDK v2 or the TypeScript `@anthropic-ai/sdk` v1, both on API version `2026-10-21`. A credential passed in code is the only one the client uses. It does not search the environment or the disk for another, so `ANTHROPIC_API_KEY` and saved profiles play no part:

```typescript
const client = new Anthropic({ authToken });
```

For Python, `Anthropic(auth_token=token)` behaves the same way, and this is unchanged from v1. The environment and disk lookup happens only when no credential is passed.